A VM with Docker and Docker Compose is enough as a place to run the components that expose private Model Context Protocol (MCP) servers to Claude Platform, and a Kubernetes cluster also works. The host alone does not complete the setup. You also need at least one MCP server in the private network, the required outbound connectivity, a tunnel, and a method of authenticating to the Tunnels API. With those in place you can deploy an MCP tunnel, which is a research preview feature.